**Stripe plugin for Claude: best-practices guidance**

The Stripe plugin for Claude supplies best-practices guidance in four implementation areas, according to its marketplace listing on claude.com: checkout flows, subscriptions, webhooks and Connect platforms. Alongside that guidance, the plugin helps developers avoid deprecated APIs and follow the patterns that Stripe recommends.